Marguerite, who owns a dog grooming salon, has read through the pay summary and told Claude it looks right. She expects the money to go out and wonders why one step is still left for her.

The payroll-prep skill in Anthropic's Small Business plugin tells Claude to stage the payroll run in Gusto, meaning prepare it without sending it, tell the owner it is ready there, and let the owner press submit. This holds even when the owner has already said yes to the run sheet, the summary she reviewed.

According to the skill, direct deposit is very hard to reverse once submitted, and the reversal itself is visible to the employee. The gap between staging and submitting is the last place an error can be caught for free, and Claude is told to give the owner that reason.